Some sales teams want their competitive reference cards to look like the rest of their company's material, with the same colors and fonts. Claude can match that branding in the battlecards it creates, provided it has a visual example to work from. The user supplies one by uploading a screenshot of the company website or of existing sales materials along with the request for the battlecard.